**I'm moving fast mode traffic from Claude Opus 5 to Opus 5.5. I assume the same beta header and the same $10 / $50 pricing carry over?**

Both change. Fast mode on Claude Opus 5.5 is priced at $8 / $40 and needs no beta flag.

What you describe is Claude Opus 5, where fast mode is a research preview on the first-party Claude API. It costs $10 / $50, and Messages API requests need beta `fast-mode-2026-02-01`.

Microsoft Foundry adds one condition for Claude Opus 5.5. Fast mode there is hosted on Azure only, and it comes as a separate deployment named `claude-opus-5-5-fast`.